**Q: The Retool plugin for Claude just looks up workflows, right? I assumed its workflow tools were only list and get.**

That assumption misses one tool. The Retool plugin's Claude marketplace listing has three workflow tools, and one of them is a delete tool:

- `retool_list_workflows`
- `retool_get_workflow`
- `retool_delete_workflow`

The list tool uses the plural "workflows" in its name, while the get and delete tools use the singular "workflow". These three are the only tools with "workflow" in their names among the 23 that the Retool plugin lists, all of which carry the `retool_` prefix.